A market intelligence agency archives the long reports its analysts get from Claude's Research feature in claude.ai. The archiver picks up documents attached to Claude's replies, and some reports are absent even though analysts read them in the chat.

The archiver calls Get chat messages (`GET /v1/compliance/apps/chats/{chat_id}/messages`), part of the Compliance API for Claude Enterprise organizations, and looks only at each message's `artifacts` array. That array lists versioned documents the assistant generated or updated. A Research report can be missing from it, and in that case the report's text is in the message's `content`.

The fix is to save `content`, the message's array of blocks, for every assistant message along with any entries in `artifacts`. Doing so also means the archiver does not depend on `artifacts` having entries, which helps because the field can be `null`.